About 56 cents per agreement or about 6 cents: that is how Anthropic's estimate for summarizing 1,000 subleases of 300,000 characters each divides out. Real bills might differ, since output length changes with the document and between runs. The lower figure comes from $54.00 input plus $7.75 output, or $61.75 USD, on Claude Haiku 5.5 at long-prompt prices for prompts over 100,000 tokens. The higher one comes from $432.00 input plus $124.00 output, or $556.00 USD, on Claude Opus 5.5.